**I'm not much of a developer. If I just tell Claude what app I want, can the Control Plane plugin actually get it online? And what if I already have some code?**

Both cases are covered, according to the Control Plane plugin's listing on the Claude marketplace. When you start from an idea, you describe the app, and Claude writes it, builds it, and deploys it to a live HTTPS URL. When the code already exists, Claude can build the app from your repository, and the listing names two hosts for that route: GitHub and GitLab. Control Plane itself is the platform that runs the containerized app.